The help desk lead at a community college wants staff to type a short command in Zoom chat, see a formatted card, and get a reply from a bot. Her developer, Mei, needs an example in which all three pieces work together.

According to the Team Chat sample comparison in the partner-built Zoom plugin, a Claude plugin in Anthropic's knowledge-work-plugins GitHub repository, the full chatbot sample fits this case. It is best when slash commands, cards and bot responses are needed together. Its listed strength is that it "Shows end-to-end chat lifecycle," so Mei can follow an interaction from start to finish in one sample.

The trade-off is complexity. The comparison warns that a full chatbot sample has "More moving parts than a simple receiver." Mei should choose it because her project combines commands, cards and responses, and expect more components to understand than a basic event receiver has.